**My renovation will drag on for months. How do I avoid re-explaining everything to Claude each time I come back?**

Track the work in a Project in Claude. A Project keeps your decisions, quotes, and progress organized as long-running work like a renovation unfolds, and it has files where you can add reference material.

Add your style guide, material choices, and budget decisions to the project's files. With those in place, you can ask questions weeks later without going over the background again. For example, after adding your kitchen material selections and budget, you could return when a contractor's quote arrives and ask about it in the Project.